**The `unknown_tag_key` response body**

`unknown_tag_key` arrives as a `400` of type `invalid_request_error` from the Claude Admin API's project tags beta when a name in `tags` isn't one of your organization's tag keys:

```json
{
  "type": "error",
  "error": {
    "type": "invalid_request_error",
    "message": "tags: every key must name a tag key defined in claude.ai's settings",
    "details": {
      "error_code": "unknown_tag_key"
    }
  },
  "request_id": "req_018EeWyXxfu5pfWkrYcMdjWG"
}
```

List your tag keys and match `key` exactly. The response doesn't say which name was wrong.